Overnight, a quiz-authoring tool for corporate trainers runs two kinds of jobs in the same workspace: quizzes for a client, and the team's own prompt experiments. By morning, both kinds show 400 errors with the code `storage_not_approved`.

That workspace has Enterprise Frontier Safeguards (EFS) on, which the company offers to its customers through Claude Platform. There Anthropic can refuse a request with a 400 approval error, and two causes match these jobs.

For the client's quizzes, the developer checks that each request carries an approved user profile ID, meaning the ID of a customer's profile that Anthropic has approved. A request without one can be refused.

For the experiments, the cause is that they are the company's own requests. The fix is to stop sending them through that workspace.